**I assumed an admin key could do everything. Why does my `sk-ant-admin01-...` key get a 403 when I request projects from the Compliance API?**

A Console Admin API key created on the Admin keys page of the Claude Console can't hold `read:compliance_user_data`, the scope for user data such as chats, files and projects. The 403 `permission_error` comes from that missing scope.

To read user data, use the other key type: a Compliance Access Key (`sk-ant-api01-...`) created in claude.ai with `read:compliance_user_data` selected.

If all you need is the Activity Feed, keep the Admin API key and call `GET /v1/compliance/activities` instead. That works only if the key was created while the Compliance API was enabled for the organization, because keys created otherwise lack `read:compliance_activities`.